**After the Helm install: putting an MCP tunnel to work**

MCP tunnels on Claude Platform are in research preview, and access is by request. The Anthropic Helm chart installs the tunnel stack on a Kubernetes cluster as a single Deployment and attaches it to a tunnel. The servers behind that tunnel, called upstream MCP servers, are the ones the cluster reaches at the addresses listed under `gateway.config.routes`.

Once the chart is deployed, an upstream server has two possible consumers on Anthropic's side. It can be attached to a Managed Agent, or it can be attached to a Messages API request. In either case the server is addressed by a URL of this form:

```
https://<route>.<your-tunnel-domain>/<path>
```

Here `<route>` is a key from `gateway.config.routes`, and `<path>` is whatever path the upstream server serves at. Using that URL in a Managed Agent session or a Messages API request also verifies the deployment end to end.

Two further bodies of Anthropic guidance accompany a running tunnel, and they answer different questions. The troubleshooting guidance for MCP tunnels is diagnostic: it helps work out why connectivity, TLS or routing is failing, so it is the place to turn when the verification attempt does not succeed. The security guidance for MCP tunnels is about protecting the deployment. Its topics are how to harden it, how to rotate credentials, and how to respond to a breach.

A team that has just finished `helm` installation can take these in order: attach a server through one of the two consumers, diagnose anything that fails, and then review hardening and rotation.